**Checking `wss://example.com` against web host rules**

Rewrite it as `https://example.com` before testing; a `ws://` URL becomes `http://` in the same manner. Handshakes need this separate treatment because an ordinary request hook in a Claude browser toolset driver (beta), such as Playwright's `context.route`, doesn't see them. Redirect hops likewise need a hook able to observe them, and service workers should be blocked. In TypeScript:

```typescript
function websocketAllowed(url: string): boolean {
  const asWeb = url.replace(/^ws:\/\//, "http://").replace(/^wss:\/\//, "https://");
  return isAllowed(asWeb); // the URL policy's own check
}
```

Without the rewrite, both WebSocket schemes are refused by the example policy's `isAllowed()` (Python: `is_allowed()`), which passes only `http`, `https` and `about:blank`.